# Self-test: five questions on measuring Claude API prompt caching

**1. An agent with prompt caching has run for three hours. Its latest response shows `input_tokens` near 4K. Did the conversation shrink?**
No. `input_tokens` counts only what was processed uncached at full price, which in a healthy loop is the tail after the last `cache_control` breakpoint. The rest was served from cache.

**2. A response contains the illustrative values below. How large was the prompt?**

```json
"usage": {
  "input_tokens": 4000,
  "cache_creation_input_tokens": 2500,
  "cache_read_input_tokens": 143500
}
```

It was 150,000 tokens. The total is `input_tokens + cache_creation_input_tokens + cache_read_input_tokens`.

**3. Which four SDKs share the expression `response.usage.cache_read_input_tokens`?**
Python, TypeScript, Ruby and Rust. It gives the number of tokens read from the prompt cache.

**4. Match each accessor to its SDK: (a) `$message->usage->cacheReadInputTokens`, (b) `.usage().cacheReadInputTokens()`, (c) `resp.Usage.CacheReadInputTokens`.**
(a) is PHP, (b) is Java, and (c) serves both Go and C#.

**5. Each turn of an agent appends 26 positions. The logged payloads are byte-identical where they overlap, yet each request writes the entire conversation to cache. What happened? Would one run of 26 parallel tool calls count the same way?**
A single turn that adds more than 20 positions moves the previous cache entry beyond the 20-block lookback window, the range searched for an earlier entry. With no entry in reach, the request rewrites everything. The parallel case counts differently, because a run of parallel tool calls collapses to one position.